To learn which plugins a Claude Code fleet installs and runs, an administrator can read two OpenTelemetry events. Every plugin that is enabled at session start produces a `claude_code.plugin_loaded` event, while installs, including ones from the `/plugin` command, produce `claude_code.plugin_installed`. If the telemetry backend shows redacted or missing names for third-party plugins and marketplaces, that is the default for both events; setting `OTEL_LOG_TOOL_DETAILS=1` changes it.